# Pairing session: configuring the JWT library

Two developers are finishing an integration with Sign in with Claude, a Beta Service that may change. They have an ID token, the JWT of user claims that Anthropic signs.

**Ana:** The library wants keys and algorithms. Where do the keys come from?

**Ben:** Anthropic publishes its public keys at the `jwks_uri` given in the discovery document.

**Ana:** That document lists algorithms too. I could allow all of them.

**Ben:** Allow one, the algorithm our app uses. We never switched the app to RS256, so ours is ES256.

**Ana:** Once the signature verifies, are we done?

**Ben:** Four claims remain, and one failure means rejecting the token. `iss` has to be `https://identity.anthropic.com/users`, `aud` has to be our client ID, `exp` has to be in the future, and `nonce` has to equal the random value we stored when the sign-in started. Most libraries handle `exp`. Many ignore `iss` and `aud` until you pass the expected values, so pass them. We compare `nonce` ourselves.

**Ana:** I've seen that issuer string already.

**Ben:** On the callback. Its `iss` query parameter, once URL-decoded, must be that exact string, although `auth.claude.com` sends the redirect.

**Ana:** Then I find the account by email?

**Ben:** By the `sub` claim. It's stable for one person in one OAuth app, and if an account has it, we start our own session for that user. Every app gets a different `sub` for the same person, so the value from our test app won't match production.